The Brand24 app for Claude lists "What caused this spike in mentions?" as the fourth example question on its Claude marketplace page. A spike in mentions is a sudden increase in visibility. According to the Brand24 listing, putting this question to Claude with the app helps the user quickly identify the events behind such an increase, with the answer based on the user's Brand24 data.